`allowed_hosts`, the host allowlist of a Claude Managed Agents (beta) cloud environment with `limited` networking, also applies to the `web_search` and `web_fetch` tools, even though they run on Anthropic's servers. A `web_fetch` call for a URL on an unmatched host returns an error result to the agent. `web_search` omits results from unmatched hosts. Any host added to the list for these tools is open to the sandbox as well.